The Bota card is the interactive element in which results from the Bota plugin appear in Claude. Pressing Play on it plays the exact moment of a Bota recording that matched the user's question. The user can also open the full transcript, which shows speakers and timestamps, and tap any line to play the recording from that point.